**`ui.render` validation failures in Claude Code mods**

A `ui.render` hook in a Claude Code mod returns a tree, and that tree has to validate. When it doesn't, Claude Code counts the hook as having returned a result of the wrong shape, which is one of the three ways a hook fails, along with throwing and timing out. The usual failure handling then applies, and the session itself doesn't break.